Effort, a setting on Claude Platform, gives a developer control over the token spending of a response. It determines how many tokens Claude uses when it responds, and the trade it offers is between thoroughness and token efficiency. An application can use it to give up some thoroughness in a response in return for spending fewer tokens on it.